**Loading tools only when a task calls for them**

On-demand discovery and loading is how Claude can cope with a catalog that numbers in the thousands of tools. Anthropic's infrastructure runs this capability, so an application built on the Claude API writes no handler for it. The feature is a server tool named `tool_search`, known as the tool search tool, and it fits applications whose set of tools has grown very large.